**A new MCP server doesn't appear until the runner restarts**

The runner of a Claude Code self-hosted environment (public beta, Team and Enterprise plans) takes in the host's config once, when it starts, so an MCP server added on the host later stays invisible to sessions until a restart. This matters for runners deployed without a container, where no image build step holds the server list. Two steps cover it: add the server as the same user the runner runs as, with `claude mcp add --scope user`, then restart the runner process.